**Q: I work on a remote box over SSH. Is there a way to log in to an MCP server for Claude Code from the command line instead of going through the menu?**

Yes. Claude Code 2.1.186 added two CLI commands for authenticating MCP servers without opening the interactive `/mcp` menu:

```bash
claude mcp login <name>
claude mcp logout <name>
```

Here `<name>` is the name of the MCP server. For your remote case, the same release included `--no-browser` stdin redirect support, which is there for completing the authentication over SSH. Use `claude mcp login` with `--no-browser` on the remote machine, and `claude mcp logout` to sign out.